Not every import into Claude Desktop on third-party (3P) has to include claude.ai history. A user who cares only about the tasks and Code sessions already stored on the computer can leave the claude.ai chats and projects out. In the import wizard's first step, **Chats**, that user clicks **Skip this step** rather than **Continue**. This works only while `allowedOrganizationUuids` isn't set, since that administrator setting disables importing earlier sessions from the computer through the wizard.